`{type: "any"}` and `{type: "tool", ...}` are the forced forms of `tool_choice` in the Claude Messages API, which require the model to call a tool. Claude Opus 5 takes both. Claude Fable 5.2 (`claude-fable-5-2`) answers either one with a 400 error, so requests that carry them have to be changed during a migration. The `{type: "auto"}` form, paired with an explicit instruction, is part of the replacement.